Documented parameters on a Claude API call from Ruby can be overridden by an extra value with the same name, which is a security reason to fill extra values from trusted input data only. The mechanism exists so that undocumented query parameters, body parameters and headers can be sent to any endpoint:

```ruby
anthropic = Anthropic::Client.new
anthropic.messages.create(
  max_tokens: 1024,
  messages: [{role: "user", content: "Hello, Claude"}],
  model: :"claude-opus-5-6",
  request_options: {
    extra_query: {my_query_parameter: "example"},
    extra_headers: {"my-header": "example"}
  }
)
```

In the Anthropic Ruby SDK the options are `extra_query`, `extra_body` and `extra_headers`, nested in `request_options:`.